**Handling `tasks/update` on an MCP server**

`tasks/update` is the MCP Tasks request through which a Model Context Protocol client answers a task that is waiting for input. A server handling it accepts `inputResponses` keyed to the outstanding `inputRequests`, which are the requests it surfaced to the client. It acknowledges the call with an empty result. Responses whose keys are unknown or already satisfied are ignored.